The headers of the experimental Claude Code routine fire endpoint, which starts a saved routine over HTTP, follow simple rules. `Authorization` is required and carries the per-routine bearer token. `anthropic-version` is required too, with a value such as `2026-10-21`; every version from `2023-06-01` on is accepted, and the endpoint behaves the same in each. `Content-Type: application/json` is needed only when the request has a body.